**Worked example: an agent that triages bug reports**

A Ruby team wants each incoming bug report handled by Claude Managed Agents (beta), Anthropic's hosted surface for stateful agents.

**Sort the settings.** The team has chosen a model, written triage instructions, and picked tools. These correspond to `model`, `system`, and `tools`, and all three go on the agent. None of them is ever placed on a session.

**Decide what repeats.** Creating the agent is a one-time act, after which the team refers to it by ID. Every bug report is a run, and every run gets its own session. The platform's Agent (once) → Session (every run) flow is mandatory, so fifty reports mean fifty sessions and still one agent.

**Generate the code.** In Claude Code the team types `/claude-api managed-agents-onboard`. The `claude-api` skill interviews them, covering Agent configs versus Sessions, a templated agent config, environments and tools, and the session loop. They come away with Ruby code that runs.

**Inspect the result later.** Once reports are flowing, `/claude-api managed-agents-secure`, from the skill bundled with Claude Code, follows the same structure. After fetching the guide "Secure your Managed Agents deployment", it reads the triage agent, the recent sessions and scheduled deployments belonging to it, and whichever environments and vaults they use. It also scans files in the current folder for strings that look like secret keys, unless told not to, and prints file names only. The agent is left unmodified. The check needs the agent's ID, the `ant` CLI set up for the agent's workspace, and a current Claude Code.